**The "up to 30% faster" figure**

Up to 30% faster output generation is the speed claim that Anthropic makes in its claude.com changelog, with Claude Fable 5.1 as the baseline. The model credited with that speed is Claude Fable 5.2, which Anthropic positions for the hardest, longest-running technical work, such as a software migration that runs for hours. The 30% is a maximum, as the words "up to" indicate.